**Why does a new user see "Almost there" in Claude for Government?**

*SSO is connected and our domain is verified, yet a new hire gets a page saying "Almost there." What's wrong?*

No routing rule covers that person yet. In Claude for Government, routing rules decide which organization people land in, and new people cannot sign in until a rule places them in one. Setting this up is the Routing step of the setup wizard. To confirm the cause, a tenant administrator opens **Identity and access**, where the attempt is listed under **Rejected sign-ins**. Selecting **Test in preview** shows whether any rule matches the person. After adding a rule that covers them, run the preview again, and have them sign in once more.